# Counting calls: how large is a detailed Claude cost export?

A team on Claude Platform on AWS wants 45 days of daily cost in full detail from the beta Usage and Cost Analytics API. Its workspaces sit in two AWS regions. The number of calls comes from three multipliers.

**Ranges: 2.** A request spans no more than 31 days, so 45 days needs two. Each sets `ending_at`, which is required alongside `time_bucket_width`, and each `starting_at` must be January 1, 2026 or later and inside the last 456 days. With `1m` buckets the cap drops to 24 hours, and the same export would need 45 ranges. The legacy Usage and Cost API accepted any range and paged forward by bucket.

**Regions: 2.** On Claude Platform on AWS, a request reports only on workspaces in the called endpoint's region. Two ranges in two regions make four requests.

**Pages: unknown in advance.** `limit` counts rows (1 to 1,000, default 20) instead of time buckets, so the page count depends on how many combinations have data.

Dimensions add no extra requests. The legacy `description` string is gone from cost rows, and its structured replacements all fit together: `model`, `cost_type`, `token_type`, `context_window`, `service_tier`, `inference_geo` and `speed`. Each row shows the actual service tier, not just `standard` or `batch`, plus `list_amount` and a six-decimal `amount` such as `"123.450000"`.

Grouping by `agent_id`, `environment_id`, `deployment_id` or `session_id` (the Claude Managed Agents dimensions), or by `user_profile_id`, `claude_tag_category` or `claude_tag_user_id`, gains nothing on AWS, where all are `null` on every row.